The Ravio MCP is Ravio's integration for Claude. According to Ravio's Claude marketplace listing, it securely connects Claude to two kinds of information: Ravio's compensation benchmark data, and the user's own pay and salary bands. Access has two conditions. The user needs a paid Ravio plan, and must hold one of four roles on it: Admin, HR, Market Analyst, or Recruiter.